An IT administrator is cataloguing a new Claude add-on and wants the exact names of the operations tied to conversations and to queries that have been reviewed. The add-on is WisdomAI, a Claude marketplace plugin for answers from governed enterprise data, and its listing names its tools. Three of them have chat in the name:

```
new_chat
get_chat_result
cancel_chat
```

Three more concern reviewed queries:

```
list_reviewed_queries
get_reviewed_query
delete_reviewed_query
```

For an accurate record she should note the spelling: the list tool uses the plural `queries`, while the get and delete tools use the singular `query`. These six are part of a longer WisdomAI tool list that also includes domain tools such as `list_domains_v2`.